**How a hook learns its session, directory and event**

A Claude Code hook, meaning a handler that runs automatically at a lifecycle event, often has to know which session called it, which directory is current, and which event triggered it. Claude Code answers all three in the JSON it sends: the session appears as `session_id`, the directory as `cwd`, and the event as `hook_event_name`. Delivery depends on the hook type. A shell command finds the JSON on stdin, while an HTTP endpoint finds it in the body of a POST request. These values belong to the common input fields, which arrive alongside event-specific fields.

```json
{ "hook_event_name": "PreToolUse", "session_id": "abc123", "cwd": "/home/user/my-project" }
```